`slack_channel_id` is a read-only String attribute of `anthropic_beta_claude_tag_bundle_target`, the Anthropic Terraform provider's data source for one Bundle attached to one Slack channel or workspace. It gives the identifier of the Slack channel the Bundle is attached to, and the value starts with `slch_`. The similar names invite confusion: this attribute holds the channel object's `id`, not Slack's `channel_id`.

```hcl
data.anthropic_beta_claude_tag_bundle_target.example.slack_channel_id # "slch_..."
```